**`MessageCreateParams` in the Anthropic SDK for C#**

`MessageCreateParams` is the object that describes a message request to the Claude API in the Anthropic SDK for C#. Its properties include `MaxTokens`, `Messages` and `Model`. This request sets `MaxTokens` to 1024, holds one user message and selects `Model.ClaudeOpus5_6`:

```csharp
MessageCreateParams parameters = new()
{
    MaxTokens = 1024,
    Messages = [new UserMessageParam("Hello, Claude")],
    Model = Model.ClaudeOpus5_6,
};
```

The finished object is passed to `client.Messages.Create`, where `client` is an `AnthropicClient`.